A telecom company is about to roll out a prompt-and-file scanner to thousands of employees who use Claude. The developer tried it with a dozen colleagues and assumes a slow scan costs nothing during the trial in shadow mode.

The scanner is an AI security server for Inference hooks, a Claude Enterprise-only feature in which Anthropic waits for an allow or deny verdict. Under enforcement, the server's round trip is added to the latency of every governed request in the organization. Two options add more waiting, and both do so in shadow mode as well. With **Validate tool calls** on, a response that produces a tool call frame pauses for its verdict. With file checks on, each checked upload waits for its own verdict.

The developer should keep verdicts fast and load-test the server before the large rollout. Work such as archiving a frame can happen after the response is sent.